**Q: Auditing a Claude API prompt for waste. What order do I go in?**

Start with instructions that trigger redundant actions, and trim wording after that. The measured evidence is lopsided. On representative benchmark evals, "verify twice" added 48% to per-case cost through duplicate lookups and re-deliberation, and "be maximally thorough" added 39% through unneeded tool calls. Those two together cost roughly twice as much as all the other measured cost-adding patterns combined. So read the prompt once asking a single question of each line: does this make the agent repeat a lookup, call a tool without need, or reconsider finished work? Test removing those lines on your own eval first. Cutting verbose phrasing is the second pass.